A food delivery company manages its clusters through Argo CD, including the Claude Enterprise MCP tunnel that exposes its dispatch tools. A fix calls for running the tunnel's setup component again, but the install currently has setup switched off.

The `setup.skip` value controls this. First set:

```yaml
setup.skip: false
```

Then start a full sync. If the company uses its own certificate authority (CA), the last step is to return `setup.skip` to `true`.

The `mcp-tunnel` Secret should stay in place throughout, since it can hold a CA already on the tunnel, which setup keeps. Setup won't run on an install whose certificate option is its own server certificate. For a research preview tunnel, this procedure applies only on release 3.0.0 or later.